Results that reconcile across domains, and multi-step workflows that compose naturally, are what Trepp says follow when property, loan and securitization data are tied together by common identifiers. Those identifiers, along with one consistent schema, are shared by all the tools in Trepp's connector for AI workflows. That connector appears on the Claude marketplace as TreppMCP.